Imagine measuring two requests to Claude by how quickly each response begins. The quantity being compared is the interval between the model receiving a prompt and generating the opening token of its output, a token being the smallest unit of a language model. The request with the lower value started responding faster. This performance metric is known as time to first token, or TTFT.